In "How to scale agentic coding across your engineering organization," Anthropic says the path from pilot to production requires patience and systematic planning. The statement concerns agentic coding tools such as Claude Code, which plan and carry out multi-step programming tasks. Organizations that invest in this foundation tend to see meaningful returns, Anthropic says, and it names three: faster development, higher engineer satisfaction, and capacity to tackle previously difficult projects.